A Claude Code session in a Claude Enterprise organization can keep being blocked once Inference hooks deny some content, since the organization's security server may see that content again in each later request. There are two ways out. Starting over takes one command, `/clear`. Going back to an earlier point means finding the prompt where the content first came in, picking **Restore conversation** if the choice appears, and then changing or emptying the prompt text that reappears in the input field. The command that offers this selection of prompts is `/rewind`.